"Can we try it now, or do we wait until it ships properly?" asks the founder of an orchard irrigation startup. Her engineer has spotted a Claude Platform capability that is not yet part of the standard API, and she has already penciled the experiment in for some later quarter.

Waiting isn't necessary. On Claude Platform, beta headers are the mechanism for reaching experimental features and new model capabilities before they become part of the standard API. The engineer finds the header that the feature requires and includes it with his requests.

In this case the capability is agent configurations in Claude Managed Agents, which let him define a watering advisor once (model, system prompt, tools) and reference it by ID in each session. They are in beta on every model, and the required header is `managed-agents-2026-04-01`. The Python SDK groups these calls under `client.beta.agents`, as in `client.beta.agents.versions.list(agent.id)`.